**Is Xvfb mandatory for Claude computer use?**

Complete beginner. I keep seeing Xvfb mentioned, but my test VM already runs a desktop.

**Answer:** It isn't mandatory. The computer use tool (`computer_toolset_20260801` on the Claude API) needs a display for Claude to interact with, and you have two ways to supply one. You can create a virtual display, which typically means Xvfb (X Virtual Framebuffer) or similar technology, or you can connect to a display that already exists, like the one in your VM.

Either way, this is a client toolset, so your application runs every screenshot, click and keystroke in an environment you control. You don't describe the display in the request: the toolset entry rejects `display_number`, `display_width_px` and `display_height_px` from earlier tool versions with an `invalid_request_error`.